**Can Claude's Slack configuration be kept as code?**

Yes, provided the organization is on Claude Enterprise. How Claude behaves in Slack is governed by Claude Tag, and the Claude Tag API is a beta (header `experimental-claude-tag-2026-10-21`) that is available to Claude Enterprise organizations only. Terraform, a tool that manages systems from configuration files, reaches this API through Anthropic's provider. Channel-level settings belong in `anthropic_beta_claude_tag_slack_channel`, and workspace-level settings belong in `anthropic_beta_claude_tag_slack_workspace`. Both names share the start `anthropic_beta_claude_tag_`.